When stock-based compensation is unusually high or contains one-time grants, a data pack should note it. Otherwise the handling is uniform: the expense is regarded as a non-cash operating expense, added back to EBITDA, and treated the same way in every period. The claim that this add-back is the industry standard for private equity analysis comes from datapack-builder, a skill in the investment-banking plugin of Anthropic's financial-services GitHub repository.